Noor maintains a service and often points Claude Code at bug reports and failed build logs, some written by people outside her team. She asks the administrator whether text hidden in one of those could make the tool ship code somewhere it shouldn't.

The Claude Code HIPAA settings example README in the anthropics/claude-code repository lists this under injected instructions, one of the things its example files don't cover. Content that Claude Code (local mode) reads from repositories, issues, and CI output can direct Claude to move content through the developer's own shell and Git. According to the README, only the sandbox network allowlist limits where it goes. That allowlist is `sandbox.network.allowedDomains` in `settings-hipaa.json`. One optional tightening empties it so sandboxed commands reach no host, though `git` against the Git host and package installs then fail inside the sandbox.